**An empty object means none, not "same as before"**

Fatima wrote a Model Context Protocol (MCP) server for a recipe app. To be helpful, it remembers what each client said it could do earlier, and when a request declares nothing, it falls back on the remembered list.

SEP-2575 ("Make MCP Stateless", created 2025-06-18) forbids that shortcut. Clients declare their capabilities, the optional features they can handle, in each request's `_meta`. An empty object has a definite meaning: the client supports no optional capabilities.

```json
"io.modelcontextprotocol/clientCapabilities": {}
```

Servers MUST NOT infer capabilities from prior requests. If a client declared several features a minute ago and now sends `{}`, Fatima's server treats this request as supporting none of them. She deletes the cache and reads the field fresh on each request.

SEP-2575 is a Final proposal kept as a historical record; authoritative requirements live in the current MCP specification.